Having read that cloud Cowork transcripts carry no default expiry, a developer at a solar installer stores only session IDs and fetches transcripts on demand. Months later, some links return 404 Not Found.

Remote session transcripts in the Compliance API, which serves Claude Enterprise organizations, indeed have no default retention period. They can still be deleted along with whatever started them. A cloud session that Claude starts from a chat goes when the chat goes, and that includes the case where the organization's custom conversation retention period deletes the chat. Deleting a scheduled task removes the sessions its runs started. The remote session endpoints stop returning a deleted session, and the Compliance API cannot recover its transcript. Save the messages themselves on a regular schedule instead of keeping IDs alone.